# Recipe: a three-tool desktop agent in the Claude Python SDK

This recipe gives `claude-opus-5-6` a subset of the computer use tool through the beta class `BetaAbstractComputerToolset20260801`. The driver below implements three of the 17 tools. Those three are on by default, and the other 14 go to the API as disabled. `display` is your wrapper around a VNC client, `xdotool`, or similar, and `ask_user()` is your function that asks a person.

```python
from anthropic import Anthropic
from anthropic.tools.computer import (
    BetaAbstractComputerToolset20260801,
    BetaComputerCursorPositionResult,
    BetaToolsetCallContext,
)
from anthropic.types.beta import (
    BetaComputerCursorPositionInput,
    BetaComputerKeyInput,
    BetaComputerTypeInput,
)


class MyDesktop(BetaAbstractComputerToolset20260801):
    def __init__(self, display, **options):
        super().__init__(**options)
        self.display = display

    def cursor_position(
        self, context: BetaToolsetCallContext, input: BetaComputerCursorPositionInput
    ) -> BetaComputerCursorPositionResult:
        x, y = self.display.cursor()
        return BetaComputerCursorPositionResult(x=x, y=y)

    def type(self, context: BetaToolsetCallContext, input: BetaComputerTypeInput) -> None:
        self.display.type(input.text)

    def key(self, context: BetaToolsetCallContext, input: BetaComputerKeyInput) -> None:
        self.display.press(input.text, input.repeat or 1)

    def close(self) -> None:
        super().close()
        self.display.close()


client = Anthropic()
with MyDesktop(
    display,
    confirm=lambda context: ask_user(f'Allow the "{context.member}" tool?'),
) as desktop:
    runner = client.beta.messages.tool_runner(
        model="claude-opus-5-6",
        max_tokens=1024,
        tools=[desktop],
        messages=[{"role": "user", "content": "Type hello in the focused window."}],
    )
    for message in runner:
        print(message)
```

Only `cursor_position` returns a result. `type` and `key` return `None`, and `key` presses once when no repeat count is given. `confirm` is required because the class implements `type` and `key`. The instance is a context manager and goes straight into `tools`. In `close()`, the base class closes first so that no call is still using the desktop.

This driver has no `screenshot` method, so add one before a task needs Claude to see the screen. A partner's driver can replace this class entirely, and the claude-quickstarts repository has a minimal, non-production VNC example under `computer-toolset`.